**I'm an Admin on our legacy seat-based Claude Enterprise plan. Where do I turn on Claude Code for people, and can I buy extra seats myself if we run short?**

Go to Organization settings > Members in the Claude Enterprise admin console; that is where you enable Claude Code for your users. On a legacy seat-based plan, enabling it means assigning a Premium seat, and your role is enough for that, because Admins and above can change a member's seat type.

Buying is different. Only Owners and Primary Owners can purchase more seats, so if you need additional ones, you'll have to ask someone who holds one of those two roles.